Before recommending an AI tool to her leadership, a localization coordinator wants to know whether real companies had used it for work like hers, or only for programming.

Anthropic's Claude Enterprise announcement of September 10, 2024 named early customers. According to Anthropic, companies like GitLab and Midjourney had used Claude for Work across a variety of tasks and stages of work. The range it listed ran from brainstorming, to streamlining internal processes, to creating and translating content, to writing code. Translation of content appears on that list next to coding, which speaks to her question. Anthropic also said that Claude collaborates with team members to create intentional outputs that unlock creativity, boost productivity and expand what is possible.